While winding down a pilot project, a site reliability engineer named Oksana plans to delete the Terraform block that turned on the Compliance API for her team's Anthropic organization. She assumes that deleting it will also switch the feature off.

That assumption is wrong. In the Anthropic Terraform provider, destroying the `anthropic_compliance_settings` resource removes it from the Terraform state but does not change the setting in the API. If Oksana only destroyed the resource, the Compliance API would stay on.

Turning it off takes two steps, in order. First she changes the `state` argument and applies the configuration:

```terraform
resource "anthropic_compliance_settings" "example_compliance_settings" {
  state = { disabled = {} }
}
```

Only after that apply does she remove the resource. Before the first step, she weighs one warning: turning the Compliance API off stops activity recording, and missed events can't be recovered.